Brand and category performance are named in three tools that Claude can use with Bloomreach: `get_discovery_brand_performance`, `get_discovery_category_performance` and `get_discovery_category_performance_table`. Four more tools carry the same `get_discovery_` prefix, namely `get_discovery_api_requests`, `get_discovery_experiment_report`, `get_discovery_media_rule` and `get_discovery_multi_slot_customizations`. Autosuggest results have their own entry, `get_autosuggest_results`. Every one of these comes from Loomi Connect, a Bloomreach plugin in the Claude marketplace.